**Q: Does it matter if I hardcode the issuer and service account IDs in my Anthropic Terraform federation rule? Copying strings seems simpler.**

It matters at teardown. The Claude API can't archive an issuer or a service account while an unarchived Workload Identity Federation rule still refers to it, so the rule must go first. Terraform destroys things in that order when `issuer_id` and `target.service_account.service_account_id` are references. Inside the `anthropic_federation_rule` resource, write:

```hcl
issuer_id = anthropic_federation_issuer.github.id
target = {
  service_account = { service_account_id = anthropic_service_account.ci.id }
}
```

Here `github` and `ci` are the names of the issuer and service account resources in your configuration. Replace any literal ID strings in those two fields with references of this form.